Costs keep appearing under an archived claude.ai project in a mobile app agency's internal chargeback report. The project was upgraded two weeks ago, and the developer assumed all usage would move to its replacement.

Some of it stays behind. An upgrade archives the classic project and creates an upgraded project in the new projects experience, with its own ID. New work runs in the upgraded project, but usage from chats and sessions that started before the upgrade still counts under the classic project and its tags.

The report should therefore include both project IDs to capture everything. The developer also leaves the tags on the classic project in place, since they are the ones that this older usage counts under. Either ID works with Claude Platform's project tag endpoints, a beta feature, so she can manage the tags on each project separately.